Nothing has to be wrong with a key for the Compliance API to refuse it. If the API was never enabled for the key's organization or parent organization, or an administrator later turned it off, the valid key receives a 400. Enabling the Compliance API and sending the request again clears it. The response has type `invalid_request_error` and this message:

```text
Compliance API is not enabled for this organization
```